**Q: I figured I could call my MCP server whatever I like, so I named it plain `weather`. I'm signing in to the MCP Registry through GitHub. Is that fine?**

It isn't. With GitHub authentication (`mcp-publisher login github`), the server name must begin with `io.github.your-username/`, where `your-username` is replaced by your own username. A valid `name` in `server.json` looks like this:

```json
"name": "io.github.my-username/weather"
```

A name without that prefix makes publishing fail with "You do not have permission to publish this server", because the authentication method doesn't match the name's namespace format. If your server is an npm package, update `mcpName` in `package.json` too, since it must match the `name` in `server.json`. The MCP Registry is in preview for now.